**Why does my runner loop variable have no finished message in it?**

*So I switched my Python tool runner to `stream=True` and kept treating each loop item as Claude's completed reply. That was apparently wrong. What am I holding?*

You're holding a stream that covers one turn. With `client.beta.messages.tool_runner(..., stream=True)`, the Claude API's beta tool runner, every pass through the outer loop yields a fresh per-turn stream. Read its events in an inner loop, then call `get_final_message()` on it to obtain the message accumulated for that turn.

```python
for stream in runner:
    for event in stream:
        print(event.type)
    message = stream.get_final_message()
    print(message.stop_reason)
```

The outer loop advances through turns, while the inner loop advances through the events of a single turn.